A working prototype, in the view of Anthropic's Founder's Playbook, is easy to mistake for concrete evidence that a startup is solving a real problem, but it is not such evidence. The playbook describes its proper role in the Idea stage, the validation phase of a startup, as a "pressure-testing prop" for conversations with potential users. The conversations themselves are what the guide counts as the real evidence.